# "Now signed in to a different Claude account"

```text
Remote Control stopped — the app running this session is now signed in to a different Claude account
```

This Claude Code message means that the app hosting the session, either the Claude desktop app or an IDE, switched accounts. Claude Code has ended the Remote Control session and can't continue it under the new account. Start a new Remote Control session under the account the app now uses. The local session is still running, only without Remote Control.